**After the tracked changes are in, Claude checks its work by converting the finished file back to markdown, doesn't it?**

It does. The redlining workflow of the docx skill, shown in Anthropic's November 2025 article on creating Skills, uses pandoc at both ends. At the start, this command produces markdown with tracked changes preserved:

```bash
pandoc --track-changes=all path-to-file.docx -o current.md
```

For final verification, Claude converts the packed Word document the same way and searches the result:

```bash
pandoc --track-changes=all reviewed-document.docx -o verification.md
grep "original phrase" verification.md  # Should NOT find it
grep "replacement phrase" verification.md  # Should find it
```

The first search should not find the original phrase, and the second should find the replacement. Claude also checks that no unintended changes were introduced.